**The five core endpoints of the Claude platform Workspaces API**

The Workspaces API, documented at platform.claude.com, lets an organization manage its Workspaces over HTTP. Five operations cover a Workspace from creation to archiving, and all of them sit under the path `/v1/organizations/workspaces`.

Two operations act on the collection as a whole. A GET request to `/v1/organizations/workspaces` lists the organization's Workspaces, and a POST request to that same path creates a new one. The HTTP method alone separates the two.

The remaining three act on one Workspace, which the path identifies by `workspace_id`. Reading a Workspace uses GET on `/v1/organizations/workspaces/{workspace_id}`, and changing it uses POST on that same path. Archiving has a path of its own, formed by appending `/archive`, and it is also a POST.

```
GET  /v1/organizations/workspaces                          List Workspaces
POST /v1/organizations/workspaces                          Create Workspace
GET  /v1/organizations/workspaces/{workspace_id}           Get Workspace
POST /v1/organizations/workspaces/{workspace_id}           Update Workspace
POST /v1/organizations/workspaces/{workspace_id}/archive   Archive Workspace
```

Creation has one failure case in which a Workspace exists even though the request returned an error. The error code is `workspace_created_incomplete`, returned with HTTP status 503, and it means that the Workspace was created but some of what the request asked for did not take effect, or may not have. The create request should not be sent again. The error's details are a `WorkspaceCreatedIncompleteErrorDetails` object, whose `workspace_id` string holds the ID of the Workspace that the request created, and the error's `message` says what to do with that Workspace.